Most workflow automation tools ask users to think like programmers: map every branch, handle every edge case, and start over when something unexpected happens. One alternative is to let people state the goal and have an agent work out the steps. That is the approach of Tasklet, a North American startup on the Claude Platform, whose cloud-hosted agents run around the clock whether or not the user's laptop is open.